The "Server-to-Server OAuth With Webhooks" guide in the partner-built Zoom plugin for Claude (Anthropic's knowledge-work-plugins repository) names three skills and numbers them in order. First is zoom-rest-api, for making server-side API calls using Server-to-Server (S2S) tokens. Second is zoom-oauth, for correctly minting S2S access tokens with `account_credentials`. Third is zoom-webhooks, which covers receiving events, handling URL validation and verifying signatures.